**Is L'Oréal's analytics tool just Claude answering questions by itself, like a single chatbot?**

No, it is a multi-agent system. Anthropic's "The Enterprise AI Transformation Guide for Retail" describes Claude as the main orchestrator, or coordinator, of 15+ specialized agents that work together to turn user questions into insights and visualizations. When a L'Oréal employee asks something in natural language, Claude coordinates with semantic API agents, with data retrieval systems, and with specialized agents for calculations, product master data and geography master data. Claude manages the overall workflow among these components and synthesizes the results they return.